Reading operation logs, Zoom Phone to Contact Center call journey history, or historical engagement logs from Zoom Contact Center calls for log-named scopes rather than dataset ones. The Zoom plugin's granular OAuth scopes reference, in Anthropic's knowledge-work-plugins repository, lists them in that order as:

```
contact_center:read:operation_logs:admin
contact_center:read:call_journey_log:admin
contact_center:read:engagement_log:admin
```

All three endpoints sit in Reports V2 (CX Analytics), beside the endpoints whose scopes follow `contact_center:read:dataset_<name>:admin`.